`getChatbotToken` is the function in the partner-built Zoom plugin (anthropics/knowledge-work-plugins) that fetches a token for a Zoom Team Chat bot. From the backend it POSTs `grant_type=client_credentials` to `https://zoom.us/oauth/token` as form-urlencoded content, with an `Authorization: Basic` header of base64-encoded `CLIENT_ID:CLIENT_SECRET`. Zoom returns `access_token`, `expires_in`, `scope` and `token_type`, and the access token then serves as the Bearer token for Chatbot API requests.

```javascript
const getChatbotToken = async () => {
  const response = await axios.post(
    'https://zoom.us/oauth/token',
    qs.stringify({
      grant_type: 'client_credentials'
    }),
    {
      headers: {
        'Authorization': `Basic ${Buffer.from(
          `${process.env.ZOOM_CLIENT_ID}:${process.env.ZOOM_CLIENT_SECRET}`
        ).toString('base64')}`,
        'Content-Type': 'application/x-www-form-urlencoded'
      }
    }
  );

  return response.data; // { access_token, expires_in, scope, token_type }
};
```